Most of the repositories that Lindiwe administers are internal tools, where paying for an automated review of Claude's own fix commits seems wasteful. The payments service is the one place where she wants those reviews to continue.

The **Skip reviews of Steward's own pushes** switch covers both wishes. It has Code Review skip pushes from PR Steward, the Claude feature that commits fixes to pull requests, and it needs both features on. At **Organization settings > Claude Ship**, it appears in two places: under the **Steward** switch for the organization, and behind **Edit** beside each repository.

A repository's choice overrides the organization's setting, so she turns it on for the organization and chooses off for payments. First she requires an approval after each push with branch rules, and checks whether any Claude Approvals policy allows merges without human review, because skipped commits can merge unreviewed while a required **Claude Code Review** check passes.